**Sending an extra result after an async call finished**

*My async call went `"running"`, Claude replied, and later I sent `"completed"`. Afterward the job emitted a few more log lines, so I sent them as another result. Can't a call be updated again?*

No, the final result closes the call. With async tools, the Claude Messages API returns the 400 error `was sent after the call ended` for exactly this sequence: a running result, then a final result, then one more result for the same call.

Remove the result that followed the final one. Those log lines won't reach Claude through that call. If Claude still needs them, return them from a later tool call, for example one to a tool that reports the work's status.